During a codebase-wide move to adaptive thinking, calls to Claude Haiku 4.5 and Claude Opus 4.5 should be left alone. Neither model has adaptive thinking in the Claude API, so there is nothing to switch them to. The way to get thinking from them is extended thinking, which sets `thinking.type` to `"enabled"` and fixes a budget with `budget_tokens`. That budget can go once those calls target a model that supports the adaptive mode. For Claude Opus 4.5, a deprecated model, the Python SDK arguments to `client.messages.create` stay as they are:

```python
model="claude-opus-4-5-20251101",
max_tokens=16000,
thinking={"type": "enabled", "budget_tokens": 10000},
```